**Sub-groups and the MCP Authorization Interest Group**

The Model Context Protocol (MCP) Authorization Interest Group does not charter a sub-group, a channel or a meeting series for each topic. Contributors who already meet on their own about a topic are welcome to continue, bringing their outcomes back to the Auth IG Call as agenda slots. A separate Working Group can still be proposed through the standard process when a deliverable genuinely needs its own decision rights, but the group treats that as the exception rather than the default path.